Picture a dialog box that refuses to close. A piano-rental company's agent, written in Python, books tuning visits in a desktop calendar, and its developer asks what would stop the program if the requests for more clicks never ended.

An agent loop for Claude's computer use tool (`computer_toolset_20260801`) should have two exits. The normal one is task completion: Claude responds without requesting any tools. The second is an iteration cap, because a potential infinite loop could result in unexpected API costs. Anthropic's sample `sampling_loop` takes `max_iterations: int = 10` and bounds the cycle with it:

```python
for _ in range(max_iterations):
    response = client.messages.create(
        model=model,
        max_tokens=4096,
        messages=messages,
        tools=TOOLS,
    )
```

Every pass makes one call to `client.messages.create`, so the default allows at most 10 calls. When the limit is reached, the sample function returns `messages` as they stand.